**Q: The Linux version of the Claude Science desktop app is already on my workstation, but I've never run it. How do I start it, and what happens the first time?**

Run this in a terminal:

```bash
claude-science serve
```

On first launch the command prints a local URL right away, and on Linux the app is used in a browser tab. Seeing the URL doesn't mean setup is done: Claude Science then continues setting up its starter Python and R environments. The command applies to a machine where the Linux version is already installed, since the app is no longer offered for download.

The desktop app itself has closed and Claude Science is now in Claude. Access to the standalone app ended on December 16, 2026, or January 8, 2027 for Enterprise.